Running sessions in self-hosted sandbox environments on the Claude platform involves polling for work and acknowledging it, but developers are not required to make those calls themselves. The SDKs and CLI include a pre-built environment worker that makes them automatically. In the beta Environments API, the two endpoints are named Poll for Work and Acknowledge Work.

```
GET  /v1/environments/{environment_id}/work/poll          (Poll for Work)
POST /v1/environments/{environment_id}/work/{work_id}/ack (Acknowledge Work)
```